Before launch, a photography-course startup labels each dependency as beta or not. Two components repeat long course outlines to Claude: a lesson Q&A endpoint and a portfolio-review agent. The tech lead wants a single label for the mechanism that makes the repeated text cheaper.

That mechanism, prompt caching, needs two labels, because its release status depends on the API. On the Messages API it is Available. On Managed Agents it is Beta. Both cover all models, so model choice does not change either label.

The Q&A endpoint, built on the Messages API, gets "Available" and must opt in with `cache_control` at the top level or on blocks. The agent, built on Managed Agents, gets "Beta" and has caching always on. The Managed Agents option is listed for the Claude API, Claude Platform on AWS, and Claude Models on Google Cloud (Anthropic managed).